After a bad deploy, the team running a furniture-assembly helper rolled its model ID back from Claude Sonnet 5.6 to Claude Sonnet 5.5. Nothing errored, yet the reasoning from recent turns went unused in open conversations.

In the Claude Sonnet line, thinking blocks (the earlier reasoning that code resends to the Claude API) carry forward only. Sonnet 5.6 reads blocks from Sonnet 5.5 and Claude Sonnet 5, and Sonnet 5.5 reads blocks from Sonnet 5. In the other direction, Sonnet 5.5 can't read what Sonnet 5.6 produced, and Sonnet 5 can read neither newer model's blocks.

So the rollback made the API drop the Sonnet 5.6 blocks, unbilled, on each request. The team should keep the full history untouched. Once the model ID returns to Sonnet 5.6, it reads its own blocks again, along with those Sonnet 5.5 wrote in between.